**Q: Model string for Claude Fable 5.2? Same one on Bedrock?**

The model ID is `claude-fable-5-2` on every platform except Amazon Bedrock. Coming from Claude Fable 5.1, the change in Python is one line:

```python
model = "claude-fable-5-1"  # Before
model = "claude-fable-5-2"  # After
```

Amazon Bedrock works differently in two ways. First, you identify the model with an inference profile ID, for example `global.anthropic.claude-fable-5-2`, in place of the plain model ID. Second, you must send the request to the `bedrock-runtime` endpoint, because that is the only Bedrock endpoint that serves Claude Fable 5.2.